**Q: I'm new to the TypeScript Agent SDK and have several MCP servers hooked up. When a tool like `mcp__something__search` runs, how can I tell which server is behind it and where that server was defined?**

Look at `McpServerProvenance`. This type identifies the MCP (Model Context Protocol) server that serves an `mcp__*` tool and records where the server's definition came from:

```typescript
type McpServerProvenance = {
  name: string;
  source: string;
  built_in?: true;
};
```

`name` is the name the server is registered under, and it matches what `mcpServerStatus()` reports for that server. `source` tells you the origin of the definition. You receive the object as `mcp_server` on tool-related hook inputs such as `PreToolUse`, and as `mcpServer` in the `CanUseTool` options. The type and the fields that carry it require Agent SDK v0.3.274 or later, so check your installed version if they are missing.